A finance analyst at a design agency is reviewing each colleague's spending cap in the company's Anthropic organization and wants to know what kinds of limit can stand behind a cap. The Anthropic Terraform provider, which is in public beta, reports effective limits through the `anthropic_beta_effective_spend_limits` data source:

```hcl
data "anthropic_beta_effective_spend_limits" "all" {
  period = ["monthly"]
}
```

Every row in its `items` list carries a read-only `source` block. That block has seven variants: `organization`, `organization_service`, `rbac_group`, `seat_tier`, `usage_tier`, `user` and `workspace`. The row's `scope` block has exactly the same seven, so the analyst needs only one list of categories for both. The `source` also matters for another column: `auto_raise` is `null` unless `source` is the member's own per-user limit (type `user`) and that limit has an automatic raise.